Which ID belongs on your requests if Enterprise Frontier Safeguards (EFS) setup on Claude Platform generates a fresh user profile while you have one that was approved earlier? Stay with the earlier one and leave the newly created profile out of your traffic. The deciding property is approval for your whole application: any user profile that already holds it remains the one to use, even when setup adds another.